A chemistry lab's literature assistant is committed to Claude Mythos 5, and the model choice is fixed. What remains open is where to host it. The assistant must chain citation lookups, following each paper's references in a loop without returning to the model between steps.

Programmatic tool calling provides that loop: Claude's code calls the citation tool from a code execution container, so chained calls become ordinary Python control flow. Add the code execution tool at version `code_execution_20260120` or later.

For Claude Mythos 5, Claude Mythos 5.1, or Claude Mythos 5.2, the developer calls the Messages API on one of three platforms: the Claude API, Claude Models on Google Cloud (Anthropic managed), or Microsoft Foundry (hosted on Anthropic). Claude Platform on AWS does not list these three models for the feature, so it drops off the lab's shortlist.